**Before I build an admin dashboard on the Claude API: which list endpoints don't paginate with `page`?**

The Models API, the Message Batches API, and several Admin API endpoints use a different cursor scheme. In requests, they take `after_id` and `before_id` query parameters in place of `page`. In responses, they return `has_more`, `first_id`, and `last_id` in place of `next_page`. Many other list endpoints, such as the beta `GET /v1/sessions`, use the `page` and `next_page` cursors. A dashboard that lists sessions next to models or batches has to handle both schemes. Because only some Admin API endpoints use the ID-based scheme, look up the exact pagination fields on each endpoint's reference page.